**Q: Budgeting question. What line item should I add for turning on server-side fallback in the Claude API?**

You don't need one. Server-side fallback, the beta feature that retries a refused request on another model and returns one response, carries no extra charge. The cost comes entirely from the attempts. An attempt is one model's try at the request, and each billable attempt is priced at the model prices of whichever model ran it.

Say a request goes to `claude-fable-5`, which starts writing and then declines, and a second model finishes the job. You pay `claude-fable-5` rates for the first attempt and the second model's rates for the other, with nothing added on top. Some attempts aren't billed at all, such as one that couldn't start.